No charge, no context window use and no effect on `max_tokens`: that is the accounting for reasoning from finished turns on Claude Haiku 4.5 and the other Claude models that keep only the turn in progress. The application may still include the old thinking blocks in its Claude API request. As soon as it sends a user message other than a tool result, the model strips those earlier blocks.